Oskar set up a script that should shorten test commands before Claude Code runs them. His test suite is small, though, so he cannot tell from the output whether the rewrite is happening.

His script is a PreToolUse hook, one that runs before each Bash tool call, and Claude Code offers two checks. The quick one is to run `/hooks` and confirm that the hook appears under PreToolUse.

To see the rewrite itself, he starts Claude Code with a debug log:

```bash
claude --debug-file ./claude-debug.txt
```

He then asks Claude to run `npm test` and opens `claude-debug.txt`. When the hook rewrites the command, the file contains a `modified tool input keys` line that lists `command` and the other Bash input fields. The first check shows that the hook is listed, and the second shows that it changed the command.